Hannah wrote a helper that lists where documents attached to her garden centre's agent come from, and she now wants to reuse it for attached pictures. The question is whether pictures have the same set of origins as documents.

They have one fewer. Her helper reads the `anthropic_beta_deployment` data source in the Anthropic Terraform provider, which is in public beta and describes a deployment as a configured instance of an agent. Under `initial_events.user_message.content`, part of the events sent to each session immediately after creation, the `image` block has a single attribute, `source`, the source of the image data. That attribute has three source attributes: `base64`, `file` and `url`. A document source has those three plus `text`, but an image source has no `text` attribute. Hannah drops the `text` case from the image version of her helper and keeps the other three.